A podcast company's show-notes generator sends two-hour transcripts to Claude, and its capacity planner tracks load by summing one usage field, `input_tokens`. Since prompt caching went live, the sum has looked implausibly tiny.

The number is accurate, but its scope is narrower than the planner assumes. With prompt caching in the Claude Messages API, `input_tokens` covers only the tokens that come after the last cache breakpoint, the point marking the end of the cached prefix. Those tokens were neither read from the cache nor written to it. The transcript sitting before the breakpoint is reported elsewhere, in `cache_read_input_tokens` or `cache_creation_input_tokens`.

When caching is effective, `input_tokens` is typically much smaller than the full input. The distinction is important for understanding both costs and rate limits, so the planner should record all three fields and add them for the real total.